**While Claude was busy, my export job produced a "halfway" note and then its final row count. Both are unsent. Which status wins?**

The newest one. With async tools on the Claude API, a `user` message carries one result for each call. Late outputs are the ones that you send after the call's first `"status": "running"` result. If several are waiting for one call, join them into a single `tool_result` block, put a line break between text outputs, and use the `status` of the newest:

```json
{
  "type": "tool_result",
  "tool_use_id": "toolu_01",
  "content": "Job 12: halfway through the export.\nJob 12: exported 4,000 rows.",
  "status": "completed"
}
```

Had the newest output been another progress note, the status would be `running`. One join is off limits: don't merge a late output into the call's first running result.